**Could someone post a whole Python file, imports included, where Claude calls my function through the SDK? Snippets keep leaving pieces out.**

Here is a full program built on the tool runner, the beta helper in Anthropic's Python SDK that runs tools when Claude calls them:

```python
import json
from anthropic import Anthropic, beta_tool

client = Anthropic()

@beta_tool
def get_weather(location: str, unit: str = "fahrenheit") -> str:
    """Get the current weather in a given location.

    Args:
        location: The city and state, e.g. San Francisco, CA
        unit: Temperature unit, either 'celsius' or 'fahrenheit'
    """
    return json.dumps({"temperature": "20°C", "condition": "Sunny"})

runner = client.beta.messages.tool_runner(
    model="claude-opus-5-6",
    max_tokens=1024,
    tools=[get_weather],
    messages=[{"role": "user", "content": "What's the weather like in Paris?"}],
)
for message in runner:
    print(message)
```

It has five parts: importing `Anthropic` and `beta_tool`, creating the client, decorating every tool function with `@beta_tool`, building the runner with `model`, `max_tokens`, `tools` and `messages`, and iterating with `for message in runner:`. Code on the async client needs `@beta_async_tool` and `async def` tools instead.